**Q: I'm writing a SKILL.md for Anthropic's Small Business plugin and it'll run in Cowork. Is there any formatting that trips up the parser there?**

Two patterns break Cowork's YAML parser, and the plugin's skill authoring reference says to avoid both.

The first is a description that contains both square brackets and pipes. Write the usage in prose instead.

The second is a bold-wrapped placeholder, meaning double asterisks around a square-bracketed word. It is a problem especially inside a fenced code block. Mark placeholders with plain angle brackets instead, as the plugin's own body template does:

```markdown
# <Skill Name>

## Step 1 — <verb phrase>
```